**Q: Just confirming before I write layout code for a Zoom Meeting SDK Custom UI app on Windows: the rectangle I pass to `SetPos()` on a video element is measured from the video container, not from the screen, correct?**

Correct. The Windows Custom UI example in the partner-built Zoom plugin of anthropics/knowledge-work-plugins states that `SetPos()` coordinates are relative to the container, not to the screen or the parent window. The container is the `ICustomizedVideoContainer` that holds the video elements. In the example's layout code, the active speaker element starts at `0, 0` and takes the top 70% when gallery elements exist:

```cpp
int activeHeight = (int)(totalHeight * 0.7);
RECT activeRect = { 0, 0, totalWidth, activeHeight };
pActiveElement->SetPos(activeRect);
```